About 3-4 minutes of setup is what it takes for the hiring-review, termination-review and policy-drafting skills to know a user's stance and fallbacks rather than apply generic ones. Users who only want to try other commands can skip this, in which case those skills run on defaults and flag any position left unset when they hit it. The optional step is offered in Part 2, the review triggers stage, of the cold-start interview that sets up the employment-legal plugin in Anthropic's claude-for-legal repository.